Two messages in the Claude Console call for your Anthropic account team when saving an Enterprise Frontier Safeguards (beta) workspace: that storage can't be attached for transcripts yet, and that the bucket can't store Cases and transcripts. Listed check failures on an Amazon S3 bucket without fixed role names are generally yours to correct, followed by another save. This guidance covers refusals under the **Safety Case and Transcript storage** setting.